An IDE offers several candidates when a developer of a weather-briefing service for sailors types `RequestOptions`, and his guess that it lives next to the tracing classes turns out wrong. He is adding OpenTelemetry settings to his Claude calls and needs the right packages.

The Anthropic Java SDK spreads these types over two packages. `RequestOptions`, the per-call options passed to `client.messages().create`, comes from `com.anthropic.core`. The three OpenTelemetry types come from `com.anthropic.core.opentelemetry`:

```java
import com.anthropic.core.RequestOptions;
import com.anthropic.core.opentelemetry.OpenTelemetryContentMode;
import com.anthropic.core.opentelemetry.OpenTelemetryOptions;
import com.anthropic.core.opentelemetry.OpenTelemetryRequestOptions;
```

`OpenTelemetryOptions` configures a client, `OpenTelemetryContentMode` supplies values such as `CONTENT`, and `OpenTelemetryRequestOptions` carries one call's conversation ID. That last class shares part of its name with `RequestOptions` but not its package.